A day after giving each department its own Claude Code rules, an Owner at an architecture software company is flooded with complaints. He wants everyone back on the old shared policy without discarding the week that he spent on the department versions.

He has no need to delete anything. Claude Code server-managed settings on an Enterprise plan have two modes, organization-wide and group-based; group configurations aren't available yet with HIPAA enabled. The banner at the top of **Organization settings > Claude Code > Managed settings** on claude.ai, where he clicked **Switch to group-based configurations**, is also where he switches back to organization-wide mode.

After that, the organization-wide configuration applies again, if the organization has one, and the group configurations are kept. Switching modes differs from deleting in this respect, because a group configuration can't be restored after it is deleted.